# Comparison: Routes to Law Firm Alerts in reg-feed-watcher

The Regulatory Source Catalog for reg-feed-watcher, a skill in the regulatory-legal plugin of Anthropic's claude-for-legal repository, lists four individual law firms and two aggregators that collect alerts from many firms. The entries below reflect URLs verified as of May 2026.

| Publisher | Type | Channel | Catalog notes |
|---|---|---|---|
| Hogan Lovells | Firm | RSS at `https://www.hoganlovells.com/en/rss` | It offers per-practice sub-feeds. |
| Covington & Burling | Firm | RSS by blog | Each topic blog is a WordPress-style site with a standard `/feed` endpoint, to be verified per blog. |
| WilmerHale | Firm | Email / HTML | No consolidated public RSS was located. |
| Wilson Sonsini | Firm | Email / HTML | No consolidated public RSS was located. |
| Lexology | Aggregator | RSS at `https://www.lexology.com/account/rss` | A free account is required, and LBR owns it. |
| JD Supra | Aggregator | RSS at `https://www.jdsupra.com/legal-news/rss-law-feeds.aspx` | No authentication is needed. |

Covington's blogs are InsidePrivacy, Global Policy Watch, Inside Global Tech and Inside Tech Media. For WilmerHale and Wilson Sonsini, email subscription is the primary channel.

The aggregators differ in control and volume. A Lexology user can assemble feeds around a chosen topic and jurisdiction, while JD Supra provides several ready-made topic feeds that the catalog describes as "Broader and noisier than Lexology."

All six are secondary sources, meaning that they summarize what regulators publish and are not regulators themselves. The catalog treats their content as leads and not as authority. A client alert stating "the FTC issued X" is a prompt to locate X on ftc.gov before relying on it, and the digest marks such items `[secondary source]`.